**A channel and its workspace both set a model for Claude Tag. Which wins, and how can I tell where a value came from?**

The channel wins. For `enabled`, `environment_id`, `guest_policy` and `model`, the nearest settings level that sets a value decides. The channel object returned by the beta Claude API endpoint `POST /v1/organizations/claude_tag/slack_channels` has a `sources` field naming each value's level. Its types include `slack_channel`, meaning the channel itself; `slack_workspace`, which carries a workspace identifier starting with `slws_`; and `slack_parent_channel`, the channel that a code channel was started from. A parent channel contributes only `instructions` and `environment_id`, so it is never where a model comes from.